**Leaving an interrupted session alone is not a safe pause**

Walking away from an interrupted Claude Managed Agents (beta) session doesn't freeze its workflow runs, which are executions of programs the agent wrote to coordinate agents. Some may still be working and some may be paused, possibly with no event showing the difference. The lifetime of a paused one continues to elapse and can run out, ending it with `timeout_error`. To keep the work going, ask the agent to continue in a `user.message`, which the runs might be waiting for. Endings are still reported through `workflow_run.status_ended` after a `user.interrupt`.